**Skip all approvals with Claude in Chrome, version 20.24353.0 or later**

**Skip all approvals** removes the site approval question for most sites when a task uses Claude in Chrome, Anthropic's browser extension, in Claude Desktop 20.24353.0 or later on third-party (3P). Claude uses those sites without asking the user. The exceptions that apply in every mode remain: Claude still asks before each action on a site that Anthropic rates as high-risk, and it can't use a site that the admin blocks.